**`result.error` on an `errored` batch result**

`result.error` holds the error details when a request in a Claude Message Batch ends with the type `errored`, and it follows the standard error shape. The `errored` type means the request ran into a problem and no message was created for it. Invalid requests and internal server errors are among the possible causes. The Message Batches API does not bill you for a request that ends this way.